**Deleting a stored Claude Code API key from zsh configuration**

A key saved in `~/.zshrc` is a permanent setting that keeps Claude Code on API billing, and a temporary `unset` does not take it out of the file. Linux users remove it for good with:

```bash
sed -i '/ANTHROPIC_API_KEY/d' ~/.zshrc
```

The macOS version adds an empty `''` argument and is followed by `source`:

```bash
sed -i '' '/ANTHROPIC_API_KEY/d' ~/.zshrc
source ~/.zshrc
```

Both `sed` commands match on the variable name `ANTHROPIC_API_KEY`.